# Looking Up One API Key with the Admin API

Anthropic's Admin API includes an endpoint named Retrieve API Key, which answers a narrow question: given the ID of one API key in your organization, what is recorded about it? The request is a `GET` to `/v1/organizations/api_keys/{api_key_id}`, and the reply describes that single key.

Very little goes into the request. The only path parameter is `api_key_id`, a string holding the ID of the key you want to look up. There is also an `anthropic-version` header, which takes a string and is optional.

Two different keys are involved in a call, and it helps to keep them apart. One is the key being described, which you identify by its ID in the URL. The other is the credential that authorizes the request, and because Retrieve API Key belongs to the Admin API, that credential has to be an Admin API key.

The endpoint describes a key without revealing it. The secret value of the API key is never part of what comes back. In the example response, the only trace of the key string is a shortened form in the `partial_key_hint` field, which reads `sk-ant-api03-R2D...igAA`.

Programmatic key management is the purpose of this endpoint, meaning code that looks up an organization's keys by ID. A person who simply wants to see their own API keys, or make a new one, should open the API keys page in the Claude Console rather than call the Admin API.